A travel booking platform stores credentials so that Claude in Slack can reach its internal inventory services. An infrastructure developer wants a history panel for each credential, showing when it appeared, when it was edited, when its secret was swapped and when it went away.

The Activity Feed records four events for the credentials of a Claude Tag Bundle while the Compliance API is on:

* `ccr_agent_proxy_credential_created`: a credential is added.
* `ccr_agent_proxy_credential_updated`: its name, hosts, or `auth` change.
* `ccr_agent_proxy_credential_rotated`: its secret is replaced outside the Claude Tag API.
* `ccr_agent_proxy_credential_deleted`: it is deleted.

The rotated event is tied to replacements made outside the API. Replacing a secret is one of the few changes for which the API and claude.ai don't record the same events, and the panel has to allow for that. The Claude Tag API is in beta, for Claude Enterprise organizations only.